**Managed `extraKnownMarketplaces` in Claude Code 2.1.321**

Managed `extraKnownMarketplaces` declares plugin marketplaces by name, and Claude Code 2.1.321 changed how those declarations are enforced. A declared name can't be added from another source, an entry from elsewhere is hidden, and plugins that the declared marketplace lists are reinstalled from it. When the declaration takes over from an undeclared source, saved data is set aside for `cleanupPeriodDays`. Options and secrets are set aside until this command is run:

```bash
claude plugin restore-set-aside
```